The maintainer of an HTTP client library gets a bug report: pooled HTTPS connections vanish a few seconds after use when the program runs in a sandboxed workload. That workload sends its traffic through srt-proxy, the proxy-only mode of Anthropic's Sandbox Runtime, which closes idle tunnels on purpose so that they do not hold a slot. The rule applies to a tunnel with no request on it and nothing queued for its client. Such a tunnel is closed 10 seconds after its ClientHello (the first message of the TLS handshake), or 6 seconds after its last response. The 6 seconds are the `Keep-Alive: timeout=5` value plus 1 second. A pooled tunnel left unused for longer than that is gone, and the client has to open a new one.